A PHP invoicing product uses Claude to draft payment reminders. Its developer plans to inspect status codes by hand after each call and to write separate handling for network failures, all so she can show a fallback template.

The Anthropic PHP SDK reports both kinds of failure through exceptions. When it can't connect to the API, or when the API returns an error response (4xx or 5xx), it throws a subclass of `Anthropic\Core\Exceptions\APIException`. Catching that parent class covers both cases:

```php
use Anthropic\Messages\Model;

try {
    $message = $client->messages->create(
        maxTokens: 1024,
        messages: [['role' => 'user', 'content' => 'Draft a payment reminder']],
        model: Model::CLAUDE_OPUS_5_6,
    );
} catch (\Anthropic\Core\Exceptions\APIException $e) {
    // show the fallback template
}
```

In this code, `$client` is the SDK's `Client` object. The specific subclasses are listed in the SDK error types reference.